A front-end developer moving a staff dashboard from one version of a store assistant to another keeps waiting for preview cards to stream in mid-answer, and they never come.

The merchant agent in Anthropic's anthropics/commerce-agents repository behaves differently on its Agent SDK runtime (`merchant_agent_sdk`) than on its Messages API runtime. On the SDK, UI arrives after the turn. Presentation payloads, including the preview card for a staged change, are returned in `result.ui` from `run_turn`. Staged changes are read from `toolset.pending_host_approvals()` rather than from a stream event. The SDK runtime also has no Merchant context block. Store context reaches the model through tool results, from `get_business_snapshot` and `recall_memories`, and one tool description is adapted to say so.